**Zoom plugin, iOS bridge: what message does the exit handler send to native?**

It sends the plain string `'close_web_vc'`. The iOS JS bridge example in the virtual-agent skill of the partner-built Zoom plugin, part of Anthropic's knowledge-work-plugins repository, defines an `exitHandler` as one member of the object assigned to `window.zoomCampaignSdk.native`. Its `handle` function takes no arguments and posts that fixed string to the native message handler named `zoomLiveSDKMessageHandler`:

```js
exitHandler: { handle: function() { window.webkit.messageHandlers.zoomLiveSDKMessageHandler.postMessage('close_web_vc'); } }
```

The value is passed directly, with no `JSON.stringify` call, so the native side receives the literal text `close_web_vc` on that handler.